Oskar handles vendor accounts for a manufacturer that has committed spend with Anthropic and also holds prepaid usage credits. Engineers are about to start scanning code for vulnerabilities during the promotional period, and he asks which pot of money drains first.

The answer comes from the launch offer terms for Claude Security, in beta on Claude Enterprise plans. The offer's promotional credits, up to $25,000 in each of two consecutive months, are used before the organization's committed spend or usage credits. They are also separate from any prepaid usage credits, so Oskar should track them as their own balance.

The credits cover usage in the new Claude Security experience. After they are used up, or after the offer ends on December 31, 2026, Claude Security usage is charged at direct token cost, with no additional platform fee.